**Q: The Zoom plugin's `virtual-agent/web` skill is something I invoke myself, like `/start`, right?**

No. In the partner-built Zoom plugin in Anthropic's knowledge-work-plugins repository, `/start` is one of the explicit slash workflows that the README lists. The `virtual-agent/web` skill, which covers the Zoom Virtual Agent SDK for web embeds, is marked as not user-invocable. Its frontmatter declares seven triggers:

```yaml
user-invocable: false
triggers:
  - "virtual agent web"
  - "zoomCampaignSdk"
  - "zcc-sdk"
  - "campaign embed"
  - "entry id"
  - "waitForReady"
  - "engagement_started"
```

Three of these are plain phrases: "virtual agent web", "campaign embed" and "entry id". The other four are technical names: `zoomCampaignSdk`, `zcc-sdk`, `waitForReady` and `engagement_started`.